# Runbook: cleaning up after a project team disbands

This runbook removes a former team's Slack channels and Bundle credentials through the Claude Tag API (beta, header `anthropic-beta: experimental-claude-tag-2026-10-21`, Claude Enterprise organizations only). A Bundle holds repositories, plugins, credentials and domain entries.

**1. Get a key that can write.** Cleanup is a change, so the key needs the scope `write:claude_tag`, and reads need `read:claude_tag`. A missing scope produces `403` `api_key_scope_missing`. If the response is `403` `organization_level_scoped_api_key_required`, request an organization-level Enterprise Admin API key from the primary owner.

**2. Turn Claude off in each channel.** Set `enabled` to false on the channel itself. A setting that the channel inherits can turn Claude on just as its own setting can.

**3. Remove the channel.** If Claude is still on, the API answers `400` `slack_channel_enabled`:

```text
id: Claude is on in this channel; set `enabled` to false on the channel and then remove it
```

**Exception to step 2.** An organization under a restricted compliance configuration, such as zero data retention, skips it. All of its `POST` requests fail with `403` `compliance_configuration_restricted`, including one that merely clears a value. Its `DELETE` requests go through, and it can remove a channel while Claude is on in it.

**4. Delete unused credentials.** A `403` with `claude_tag_credentials_not_enabled` means that the organization can't use the credential endpoints. Hand the deletion to an organization owner, who does it in claude.ai.

**5. Pass on runner pool changes.** If the cleanup would take a channel or workspace off a restricted runner pool, or put one on it, the API refuses with `400` `runner_pool_restricted`. An organization owner makes that change in claude.ai as well.